An observability endpoint that requires an API key needs to receive it on every delivery from the Claude API. For a platform set up with the **Custom** provider option in the Claude Console's OpenTelemetry destination form, you supply that key as the value of the platform's API key header. Don't place credentials anywhere other than a header value. Expect the values to be hidden afterward, since the Console never displays them again after the save. The field that takes these entries is **Request headers**.